Hooks in managed settings can fail to load, and release 0.3.329 of the Claude Agent SDK for TypeScript added a signal for that case. The signal is a warning, delivered as a `system/informational` message. A host that wants to tell it apart from other informational warnings checks the tag, which for this failure is `managed_hooks_not_loaded`.